**Q: "Self-learning" how? What makes the Twilio Feature Factory learn?**

Two mechanisms do it, according to Michael Carpenter, the Twilio Director of Product who built the Feature Factory with Claude Code. He built hooks that catch new learnings whenever an error occurs, and he built custom skills that capture domain knowledge from every session.

The Feature Factory is a development system that takes a brainstormed idea through a pipeline of specialized subagents to produce specs, tests, working code and documentation. Carpenter told Anthropic in a customer Q&A that the pipeline is the simple view of it, and that "the real leverage is that the system learns as it goes."